To find out which calls Claude Code denied during an unattended `claude -p` run started with `--permission-prompts none`, request streamed output with `--output-format stream-json`. The denials then show up in two places. Within the stream, they arrive as system messages called `permission_denied`. At the end, the final result message gathers them in its `permission_denials` field.

```bash
claude -p "Update the dependency pins and run the tests" \
  --permission-mode auto --permission-prompts none --output-format stream-json
```